A backend developer is setting up a nightly job that records how many artifacts his company creates with Claude. He plans to reuse an API key from another project and wonders whether any key will do.

Not every key will. The job calls Get Artifact Activity, the beta Claude API endpoint `GET /v1/organizations/analytics/artifacts`, which reports an organization's artifact creation for a single day. That endpoint requires an API key with the `read:analytics` scope, a scope being a permission attached to the key. Before scheduling the job, he should confirm that the key stored in `ANTHROPIC_API_KEY` carries `read:analytics`. The key travels in the `Authorization` header as a bearer token:

```bash
curl -G https://api.anthropic.com/v1/organizations/analytics/artifacts \
    -H "Authorization: Bearer $ANTHROPIC_API_KEY" \
    -d 'date=2026-09-01'
```